**Progress update frequency is variable**

Progress update frequency on Claude Platform has no fixed rate. These updates, a beta feature on models including Claude Fable 5.2, Claude Opus 5.5 and Claude Sonnet 5.6, are short notes placed in `thinking` blocks right before tool calls. A tool call has at most 1 update ahead of it, and Claude can skip any of them. The count falls under two conditions: a higher effort level, and tool calls that run on in a long chain. An interface should therefore not assume one note per call.